**Prompt hook on `UserPromptSubmit` returns `"ok": false` in Claude Code. Does Claude keep going like it does on `Stop`?**

It doesn't. A prompt-based hook (`type: "prompt"`) asks a Claude model for a JSON decision, and the effect of `"ok": false` depends on the event. Three events share one outcome:

- `PostToolBatch`
- `UserPromptSubmit`
- `UserPromptExpansion`

On each of them the turn ends, and the `reason` from the model's response appears in the chat as a warning line.

`Stop` and `SubagentStop` are different. There the `reason` is fed back to Claude so that it keeps working, unless the response also sets `"impossible": true`. For a `UserPromptSubmit` hook, write the prompt knowing that the `reason` will be displayed in the chat.